**Q: So here's my situation: I run a tiny shop and I don't have any bookkeeping tool yet. What does Anthropic's small-business plugin do with someone like me during onboarding?**

It still runs. Under the plugin's connector neutrality rule (`shared/connector-neutrality.md`), when an owner has no tool in a category, the recipe's zero-connector path runs, meaning the version of the workflow that needs no connected tool. The plugin's README says skills can work from a CSV export, a pasted email, an uploaded PDF or plain conversation. Onboarding then names only the missing category and attaches no product name to it. The rule's sample wording is "when you pick a bookkeeping tool, connect it and this gets deeper." You hear "a bookkeeping tool," and the choice of vendor stays with you.